A system administrator, Ravi, lets Claude Code run install scripts on a shared workstation, but he doesn't want those scripts altering machine-wide configuration or dropping new programs into the system's binary folder.

Claude Code's `sandbox.filesystem.denyWrite` setting lists paths that sandboxed commands can't write to. Naming `/etc` and `/usr/local/bin` keeps them from changing system configuration or installing binaries. Ravi adds this to `settings.json`:

```json
{
  "sandbox": {
    "filesystem": {
      "denyWrite": ["/etc", "/usr/local/bin"]
    }
  }
}
```

A single leading `/` marks an absolute path in sandbox lists. Claude Code enforces the list at the OS sandbox boundary, so it also applies to each subprocess a sandboxed command starts, such as `npm`. It restricts only commands that run inside the sandbox.